**Q: A colleague told me the quality screen in the idea-generation skill wants insiders to own more than 5% of the company. Is she right, and what else is on the list?**

She is right. Insider ownership above 5% is one of six criteria in the quality screen of the idea-generation skill in Anthropic's anthropics/financial-services repository. The screen also asks for consistent revenue growth over 5 or more years and for margins that are stable or expanding. On returns, it sets ROE (return on equity) above 15%. Two criteria come without a numeric threshold: low debt/equity and high free cash flow conversion, meaning that much of the company's earnings turns into free cash flow.